Sofia validates Model Context Protocol (MCP) messages against the specification's JSON schema. A message setting a minimum of 0.5 kept failing her checks, even though the TypeScript definition allowed it, so she patched her local copy of the schema by hand.

The mismatch was an error in the MCP specification's `schema.json`. The minimum, maximum and default fields had been typed as integers only, while the TypeScript definition declares them as `number`. The cause was running the schema generator with this option:

```
--defaultNumberType integer
```

MCP specification revision 2026-07-28 corrected `schema.json` so that minimum, maximum and default are typed as `number`, matching TypeScript. When Sofia validates against the 2026-07-28 schema, fractional values such as 0.5 fit those three fields, and she can drop her hand-made patch.